Injecting an extra user instruction after a tool call, in the beta tool runner of the Claude API's C# SDK, means taking over that turn's history. First find Claude's tool request with `TryPickToolUse`, and leave state alone unless the stop reason is `tool_use` and a block exists. Next execute the tool (`getWeatherTool` in this case) and wrap its output in a `BetaToolResultBlockParam` that carries the block's ID. Finally hand the assistant turn, the result and the instruction to `PushMessages`.

```csharp
await foreach (var message in runner)
{
    var toolUseBlock = message
        .Content.Select(block => block.TryPickToolUse(out var toolUse) ? toolUse : null)
        .FirstOrDefault(toolUse => toolUse is not null);
    if (message.StopReason != "tool_use" || toolUseBlock is null) continue;

    var toolResult = new BetaToolResultBlockParam(toolUseBlock.ID)
    {
        Content = await getWeatherTool.ExecuteAsync(toolUseBlock, default),
    };
    var assistantTurn = new BetaAssistantMessageParam
    {
        Content = new BetaMessageContentParam(
            JsonSerializer.SerializeToElement(message.Content.Select(block => block.Json).ToArray())
        ),
    };

    runner.PushMessages(
        assistantTurn,
        new BetaUserMessageParam { Content = new List<BetaContentBlockParam> { toolResult } },
        new BetaUserMessageParam { Content = "Also check Boston." }
    );
}
```